**Worked example: scoring a hypothetical company on the Life Sciences AI Adoption Index**

The Life Sciences AI Adoption Index, part of Anthropic's Enterprise AI Transformation Guide for Life Sciences, is filled in before an organization's first pilots. Each dimension falls at Building foundation (1–2), Growing capability (3–4) or Transformation ready (5–6). The company and its scores here are invented for illustration.

*Data infrastructure: 2.* The company's lab, clinical and manufacturing systems are siloed, and data is entered by hand. A centralized warehouse with basic governance and lineage tracking would reach the middle level, and a modern platform with automated bench-to-submission pipelines would reach the top.

*Technical capabilities: 3.* It has moved beyond the lowest level, defined by legacy LIMS (laboratory information management system) and ERP (enterprise resource planning) software with limited cloud adoption. It now has hybrid cloud, basic DevOps and some API integrations. Cloud-native systems, a strong engineering team and real-time data access define the level above.

*AI and ML maturity: 4.* An image analysis model is in production, which matches the middle level's initial models; predictive analytics would also qualify. That is more than exploratory tools alone, but short of multiple AI applications across the development lifecycle.

*Validated data and IP governance: 1.* No formal governance covers AI inputs. Data classification in progress and basic access controls would mark the next level. The highest requires validated data sources, clear IP ownership and audit-ready provenance.

These four dimensions total 10 points. Suppose the remaining dimensions add 14, giving 24. That result lies in the 16-to-29 band, moderate readiness, for which the guide recommends beginning with three to five strategic pilots while addressing foundational gaps.